**The create request is where a thread gets its `tools`**

The create request opens a message thread in the Claude Messages API, and every request after it is a continue request, which can't send `tools`. The wait tool for async tools therefore has to be declared on the create request. If it was omitted, replay the conversation in a new create request that declares it. Since this changes `tools`, some models need the `thinking` blocks left out of the replay.